**Checking whether a repository can run Claude Security in GitHub Actions**

A repository on GitHub Enterprise Server or on GHE.com (data residency) cannot use this scan, and neither push events nor a merge queue can be scanned with it. Fork pull requests cause the job to fail under the default settings. What does work is GitHub.com with a GitHub-hosted Linux runner, such as the `ubuntu-24.04` runner in the sample workflow. These limits describe the GitHub Action of the Claude Security plugin for Claude Code.